Configuring the built-in tools of a Claude Managed Agents agent happens at two levels inside one `tools` array entry. A setting that should reach every tool, either the `enabled` boolean or a `permission_policy` object, goes in `default_config`. An exception for a single tool goes in `configs`. Both fields can be left out; the only mandatory field is `type`, whose value is `"agent_toolset_20260401"`.

```json
{
  "type": "agent_toolset_20260401",
  "default_config": { "enabled": true, "permission_policy": { "type": "auto" } },
  "configs": [{ "name": "web_fetch", "enabled": false }]
}
```